Repeated applies keep a GitHub-hosted skill at one commit, even though its URL names a branch. When the `ant` CLI's `ant apply` downloads that directory and uploads it to the Claude API, it pins the resolved commit in the lockfile `claude-lock.json`, and later runs stay on it. Once you want the URL resolved afresh, for example to pick up a fix pushed to the branch, run the command with `--upgrade`:

```bash
ant apply --upgrade .
```